# Code Review: A Custom Tool Handler for Managed Agents Workflow Runs

This Python SDK handler serves a Claude Managed Agents session whose agent starts workflow runs, which are background executions of agent-written programs that use many session threads. The feature is in beta (header `managed-agents-2026-04-01`) on the Claude API, Claude Platform on AWS, and Claude Models on Google Cloud (Anthropic managed). The first draft queued custom tool calls until the session went idle and then ran them all. The revision follows, where `approved_by_user` and `call_tool` are the application's functions.

```python
if event.type == "agent.custom_tool_use":
    try:
        allowed = event.evaluated_permission == "allow"
        if event.evaluated_permission == "ask":
            allowed = approved_by_user(event.name, event.input)
            client.beta.sessions.events.send(session_id, events=[{
                "type": "user.tool_confirmation",
                "tool_use_id": event.id,
                "result": "allow" if allowed else "deny",
            }])
        if allowed:
            result = call_tool(event.name, event.input)
            client.beta.sessions.events.send(session_id, events=[{
                "type": "user.custom_tool_result",
                "custom_tool_use_id": event.id,
                "content": [{"type": "text", "text": result}],
            }])
    except anthropic.BadRequestError as error:
        print(error.message)
```

**Timing, fixed.** A run's thread can be waiting on the client while the session still reports `running`, so each call is now answered on arrival.

**Permissions, fixed.** An `allow` call runs. An `ask` call sends the decision first and runs only after approval. Any other value leaves the tool unrun.

**Late results, fixed.** The server can refuse a result that comes late, which the `except anthropic.BadRequestError` clause catches.

**Serial handling, open.** Calls are processed one by one, so a pending approval delays the rest. If a call closes during that wait, after an interrupt or because the server archived its thread, this code still executes the tool.

**Built-in and MCP tools, open.** If these ask for confirmation, add a branch answering every `agent.tool_use` or `agent.mcp_tool_use` with `evaluated_permission` of `ask`. Approving all of them automatically would turn `always_ask` into the equivalent of `always_allow`.